**Memo to build owners: SDK versions needed for `auto` in Claude Managed Agents**

Several of our services will start sending `"permission_policy": {"type": "auto"}`, the setting that has the server evaluate each tool call. It is accepted in a toolset's `default_config`, in an individual `configs` entry and on a custom tool, and both `agent_toolset_20260401` and `mcp_toolset` take it. Check with the service owner before applying it to an `mcp_toolset`, because calls to a third-party service can then run with nobody reviewing them.

Four SDKs express the policy through a dedicated type, available from these releases:

| SDK | From version | Code |
|---|---|---|
| C# | 12.48.0 | `PermissionPolicy = new BetaManagedAgentsAutoPolicy()` |
| Go | 1.72.0 | `OfAuto: &anthropic.BetaManagedAgentsAutoPolicyParam{}` in the `PermissionPolicy` union |
| Java | 2.63.0 | `.permissionPolicy(BetaManagedAgentsAutoPolicy.builder().build())` |
| PHP | 0.48.0 | `permissionPolicy: BetaManagedAgentsAutoPolicy::with()` |

A service pinned below its row has two options. It can upgrade the SDK, or it can build the request with cURL or `ant`.

Python, TypeScript and Ruby services write the policy the way it looks in JSON: a dict in Python, an object literal in TypeScript, a hash in Ruby. One wrinkle affects the first two. Their SDKs type-check `{"type": "auto"}` only from the release that adds it, so a type checker may flag the value on an older release. That complaint comes from the SDK's types alone, since the wire API accepts the value regardless of which release sent it.